**Q: I've written plenty of firewall and ACL rules, and srt's filesystem config puzzles me. For reads the allow wins, for writes the deny wins. Why aren't they consistent?**

The mismatch in Anthropic Sandbox Runtime (srt) is intentional: `allowRead` overrides `denyRead`, while `denyWrite` overrides `allowWrite`. The arrangement lets you carve exceptions in both directions. With reads, which are allowed by default, you deny a broad area and then carve a readable region out of it, as in `denyRead: ["/Users"], allowRead: ["."]`. With writes, which are denied by default, you allow an area and then carve a protected region out of it by listing that region in `denyWrite`. In both cases, the list that creates the exceptions is the one that takes precedence.